Two inputs to Claude can have exactly the same length and still cost different amounts. Compare an ordinary sentence of 100 characters with a URL of 100 characters: the URL is the more expensive one. What differs is how many chunks the text is divided into before the model processes it. Those chunks are tokens, and their number, not the number of characters, is what Claude usage is based on.